Enrollment in an Apollo.io outreach sequence is step six of the `sequence-load` skill in the Apollo plugin for Claude Code and Cowork. The created contact IDs go in as an array under `contact_ids`, and the chosen email account's ID goes in `send_email_from_email_account_id`. Both `id` and `emailer_campaign_id` receive the same sequence ID. The skill sets `sequence_active_in_other_campaigns` to `false`, calling that the safe default. These values are sent to `mcp__claude_ai_Apollo_MCP__apollo_emailer_campaigns_add_contact_ids`.